A `write` OAuth scope lets a Zoom integration add a background image or a background folder, but the Zoom plugin's granular scopes reference (anthropics/knowledge-work-plugins) lists other scopes for changing or removing one. Updates take the `update` action, removals take `delete`, and get or list calls take `read`. These four separate actions apply to `background_library_content` and `background_library_folder` alike, the two resources of the Zoom Rooms background image library.